On her second week at a travel-booking company, Lucía, a backend developer, needs to know whether a colleague has already built an agent or an API for looking up itineraries. She checks one portal for APIs, a wiki for agents and a chat thread for language models, and she still is not sure.

The MuleSoft plugin in the Claude marketplace has a feature called Discover for this kind of lookup. According to the MuleSoft listing, Discover lets users of the MuleSoft MCP server "search and browse APIs, agents, MCP servers, and LLMs in one place." MCP stands for Model Context Protocol, and LLMs are large language models. All four kinds of resource appear together, so Lucía has one location to search or browse. The plugin is added from its listing page with "Add to Claude".